The Cyber Verification Program is one of Anthropic's verification programs, and verification through such a program is the condition for using Claude Mythos 5.2. The model is available only to verified organizations. There are two ways to request access: apply to the program that covers your use case, or contact your account team. Claude Fable 5.2, which has the same capabilities, is open to all customers on the Claude API.